An engineer at a manufacturing firm kept pasting records from an internal tool into Claude by hand. The setup screens of his company's "Ask Your Org" project had suggested only a few services, and he assumed those were the only ones allowed.

The assumption was wrong. "Ask Your Org" is Claude's enterprise search project for Team and Enterprise plans, and it reaches work tools through connectors, the integrations that link Claude to a service. Guided onboarding recommends a few connectors, but the project is not restricted to them. He can add connectors that are available through Settings > Connectors. He can also add a custom connector, with one condition: his organization has to permit custom connectors. Once a connector is added and he has authenticated with his own credentials, Claude can search it within his existing permissions.